**Architecture decision record: hosting a long-running triage assistant that changes rules mid-session**

*Context.* The assistant receives new operator rules while a conversation is under way. Claude Platform's mid-conversation system messages cover this need on select models. They are eligible for HIPAA readiness and for zero data retention, with restrictions applying to Covered Models.

*Option A: Managed Agents.* A rule is delivered as a `system.message` event. The event takes effect in the turn where it is sent and keeps governing every turn afterward. Editing the agent's own `system` field is no substitute, since that field cannot change while a session is running.

*Option B: the Messages API.* The application appends a message with `role: "system"` to `messages` at the spot where the rule should begin to apply:

```json
{"role": "system", "content": "Route billing tickets to the finance queue."}
```

*Constraint.* The team deploys on Amazon Bedrock. For this feature, that platform's availability has a Messages API entry and no Managed Agents entry. It covers nine models: Claude Fable 5.1, Claude Fable 5, Claude Mythos 5.1, Claude Mythos 5, Claude Opus 5.5, Claude Opus 5, Claude Opus 4.8, Claude Sonnet 5.5 and Claude Haiku 5.5. Amazon Bedrock (`bedrock-runtime`) is listed separately and has its own model set.

*Decision.* Option B, on Claude Opus 5.5.

*Consequences.* The application assembles `messages` itself and chooses where each rule goes. Claude Opus 5.6, Claude Sonnet 5.6, Claude Fable 5.2 and Claude Mythos 5.2 are absent from the Amazon Bedrock list, so none of them is a candidate for this design on that platform.